**How to prepare for the ai-governance-legal cold-start interview**

The `cold-start-interview` skill sets up the `ai-governance-legal` plugin from Anthropic's `claude-for-legal` repository by interviewing you and writing a practice profile, the file that the plugin's other skills read.

1. **Gather your documents.** The interview's opening says it will ask for your AI or acceptable use policy, a prior impact assessment if you have one, and your key vendor AI agreements. It expects to learn more from these than from your answers.

2. **Expect setup questions first.** Part 0, "Who's using this, and what's connected," comes before any AI governance specifics. The skill describes these questions as shaping how the plugin works, not what it can do.

3. **Have escalation details ready if your organization has a hierarchy.** A midsize or large firm is asked about its approval chain, its billing thresholds and who signs off above the user. An in-house team is asked about its escalation matrix, who the GC or CLO is, and when something goes to the business. Both go through the standard escalation chain in Part 4 of the interview.

4. **Describe an unusual practice in your own words.** If your work fits none of the standard settings, as with public international law, amicus-only work, academic consulting or a pro bono panel, Claude is told to ask what you do, for whom, in which jurisdictions and forums, and what the work looks like. It builds the profile from that account and marks each template field as filled, adapted or left empty. The skill treats a sparse but true profile as better than one forced into the template.

5. **Check the written result.** Your practice setting should appear on the `**Practice setting:**` line under `## Company profile`, and it should shape the structure of `## Governance team and escalation`.